Grace runs communications for a nonprofit and has connected nothing but Google Drive. She wants to know how far she can trust brand findings drawn from that one place.

Tribe AI's Brand Voice plugin for Claude Cowork flags this situation. Its `/brand-voice:discover-brand` command, which searches connected platforms for brand materials and produces a discovery report, validates platform coverage before searching. If only one platform is connected, it tells Claude to warn:

"Discovery works best with 2+ platforms for cross-source validation. Results from a single platform will have lower confidence scores."

Because Google Drive is a document platform, Grace receives a warning rather than a stop. Connecting a second platform, such as Notion or Slack, would give discovery another place to validate its findings against.